**What happens when the Claude API answers with a status my SDK has no named exception for?**

You catch the broad error-response type and compare the status yourself. A 402 `billing_error` is the typical case, since it has no class of its own.

| SDK | Catch | Compare |
| --- | --- | --- |
| Java | `AnthropicServiceException` | `statusCode()` |
| PHP | `APIStatusException` | `status` |
| Ruby | `APIStatusError` | `status` |

In Ruby it looks like this:

```ruby
rescue Anthropic::Errors::APIStatusError => e
  raise unless e.status == 402
  # billing or payment problem
```

Rust follows the same idea without classes. When a status has no `ApiErrorKind` variant, compare `error.status()` on the error inside `CallError::Api(error)`. Keep your narrower handlers above the broad one so that they still run.